**Plugin dependencies in Claude Code: install and enable**

Dependencies are other plugins that a Claude Code plugin declares it depends on. Installing such a plugin from a marketplace also installs and enables its declared dependencies at the same scope, and the success message lists them. Enabling the plugin also enables any dependencies that are installed but disabled. If a declared dependency isn't installed, the enable fails, and the message tells you to install that dependency first.